Kofi, a consultant, keeps a separate AWS profile for each customer and calls Claude through Amazon Bedrock from Python. His shell also has a region variable left over from another project, and he wants to know which setting decides where a request goes.

In version 1 of the Anthropic Python SDK, `AnthropicBedrock` and `AsyncAnthropicBedrock` resolve the AWS region in this order:

1. the `aws_region=` argument
2. the `AWS_REGION` / `AWS_DEFAULT_REGION` environment variables
3. the configuration of the boto3 session for the given `aws_profile`

His leftover environment variable therefore wins over the profile's region. He can unset it so the profile applies, or override both with `AnthropicBedrock(aws_region="us-east-1")`. The third step changed from `0.x`, which ignored the profile argument for region lookup. If none of the three supplies a region, the client raises a `ValueError` at construction time.